`sandbox.failIfUnavailable` no longer stops three kinds of hosted session from starting, as of Claude Code 2.1.325. Claude Code on the web, cloud scheduled tasks and Cowork cloud sessions now start despite the setting. The reason given for the change is that the hosted container has no command sandbox.